On a train with a patchy connection, the developer of a fitness-coaching app can't remember which options the agent-creation command takes, and searching the web is slow. The Anthropic CLI (`ant`) describes itself at two levels. `ant --help` lists the resources that the CLI exposes, and `--help` appended to any subcommand shows that subcommand's flags.

```sh
ant --help
ant beta:agents create --help
ant messages create --help
```

The first line answers the question of which resources exist. The second and third lines answer what she can pass to a particular action, in this case creating an agent (a beta resource) or sending a Messages API request. Since commands follow `ant <resource>[:<subresource>] <action> [flags]`, these two levels take her from a resource name to a complete command.